**Our self-hosted Claude Managed Agents server talks only to Microsoft Foundry for inference, never straight to Anthropic. So it's just Microsoft's terms we need to read?**

Read both. With Microsoft Foundry as the inference provider, the server connects to Foundry, but Anthropic still operates the model and processes the calls. Anthropic's [data use terms](https://www.anthropic.com/legal) apply to those model calls, and that's true under both of Foundry's hosting options, so picking one option over the other doesn't change it. Microsoft's terms apply as well, covering your use of Foundry.

Separately, some models have a data retention requirement of their own that applies wherever they're offered.